A user whose selected model fails in Claude for Outlook can switch to a different one in the model menu when the organization connects directly to Amazon Bedrock or Google Cloud Vertex AI, or through an LLM gateway whose `gateway_api_format` is `bedrock` or `vertex`. The menu is shown on all of these paths because the add-in fills it from a built-in model list.